**`credential_expires_at` on `SDKResultMessage`**

`credential_expires_at` is an optional string on the TypeScript Agent SDK's final result message, `SDKResultMessage`. It holds an ISO 8601 timestamp for when the stored claude.ai login or the Enterprise Admin Console sign-in is expected to end, whichever is first. The date is not guaranteed: the login can end up to three days before it. Other kinds of credentials don't produce the field, and it is also left out when no date is known. It requires Agent SDK v0.3.318 or later, and v0.3.347 or later for the Admin Console sign-in.